Aiko, a release coordinator, wants a record in Slack of how an important pull request is progressing. She does not want a notification every time its automated checks (CI) pass, because she only needs to step in when something breaks.

In Claude Tag, the wording of the subscription prompt decides this. A subscription has Claude watch a GitHub pull request and post updates in the thread. Aiko separates posting from tagging:

```text
@Claude subscribe to PR #519 in acme/data-pipeline. When CI finishes or a review arrives, post here, and tag me if anything failed.
```

The prompt asks for a post on each CI result or review, but for a tag only on failure. Passing runs therefore land in the thread without notifying her, and a failure tags her. The repository has to be granted to the channel by an admin.